**Open IP allowlist** takes a locked-out admin or owner to the allowlist settings, provided the checkbox allowing that page from any IP address is selected. Going directly to the settings page also works: Security in the Claude Console, or **Organization and access** in claude.ai. Click **Add it** to add your current address, or turn the allowlist off, then click **Save** and confirm. Access may need up to 15 minutes to come back. IP allowlisting is in beta, and Claude Enterprise reserves this step for owners and primary owners.